# Design note: who gets through a Claude Code gateway with company sign-in

From v2.1.347, Claude Code can authenticate developers to an LLM gateway with tokens from an OpenID Connect identity provider, configured by the `inferenceIdpOidc` managed setting. Access then depends on decisions in three places.

**The identity provider decides who may obtain a token.** Assign the Claude Code application to the users or groups allowed to use the gateway. On Microsoft Entra ID this step changes the default, because anyone in the tenant can sign in until the application is restricted.

**Claude Code's settings decide which token is sent.** Without further configuration, the gateway receives an ID token in the `Authorization: Bearer` header. Some gateways need an access token. For those, add `bearerTokenType` and `scopes` to `inferenceIdpOidc`, and have the gateway look for its own audience.

**The gateway decides which tokens count.** Four properties should be checked on every token: signature, issuer, expiry, and audience. The audience is the `aud` claim, and limiting it keeps out tokens that were issued for other applications.

| Token Claude Code sends | Audience the gateway accepts |
| :- | :- |
| ID token | Claude Code's client ID, or Claude Desktop's when the gateway serves both apps |
| Access token | The audience assigned to the gateway |

The choice of token and the audience rule have to match. A team that moves from ID tokens to access tokens changes `inferenceIdpOidc` and also changes the audience that the gateway checks for.